The Claude Code message "Your organization's managed settings need your approval" is resolved by running `claude` in a terminal, approving the settings if the security approval dialog appears, and rerunning the command that stopped. Claude Code keeps the approval and the approved settings in the configuration directory. If the stopped command ran as another user or with `CLAUDE_CONFIG_DIR` set, run `claude` the same way so that both use the same directory.